**`presence` to `Condition.verificationStatus` in clinical-note-extract**

The clinical-note-extract skill in Anthropic's anthropics/healthcare repository labels each finding with a `presence` value, which records whether a clinical note says the finding is present, absent or possible. Its optional FHIR export carries that value into `Condition.verificationStatus`, with one FHIR status for each of the three values:

```
presence: absent    →  verificationStatus: refuted
presence: possible  →  verificationStatus: unconfirmed
presence: present   →  verificationStatus: confirmed
```